**I want users to pick a message template from my MCP server and get suggestions while typing an argument. How is that done in the TypeScript SDK v2?**

Register a prompt, MCP's term for a message template that a user invokes by name. `server.registerPrompt` takes a name, a config with `title`, `description` and an `argsSchema` built with `z.object`, and a handler that returns a `messages` array. Wrapping an argument in `completable`, with its schema and a function that returns suggestions, lets clients autocomplete it as the user types. In the example, `example_search_users` is a tool on the same server.

```typescript
import { completable } from "@modelcontextprotocol/server";
import * as z from "zod/v4";

const TEAMS = ["engineering", "marketing", "sales"];

server.registerPrompt(
  "example_team_report",
  {
    title: "Team report",
    description: "Summarize who is on a team",
    argsSchema: z.object({
      team: completable(z.string().describe("Team name"), value => TEAMS.filter(team => team.startsWith(value)))
    })
  },
  async ({ team }) => ({
    messages: [
      {
        role: "user",
        content: { type: "text", text: `Use example_search_users to find everyone on the ${team} team, then summarize the team in a short table.` }
      }
    ]
  })
);
```